In Anthropic's Claude for Financial Advisors plugin, the prospect-intake skill covers the intake step and stops there. It does not produce the investment proposal, it does not recommend an allocation, and it does not quote fees. What it does supply is a detailed handoff, and the firm's analysts use that handoff to build the full proposal, meaning the proposed allocation, expected outcomes, fees and transition plan.